**Q: So I've been asked to script our Zoom Contact Center flows: bring one in, tweak it, push it live, maybe clean up old ones. Do I need a pile of different scopes for all those changes?**

One classic OAuth scope lists all of those operations: `contact_center_flow:write:admin`, tersely described as "flow write". In the scopes reference of the Zoom plugin's oauth skill (anthropics/knowledge-work-plugins), its associated APIs are Import a flow, Edit a flow, Publish a flow and Delete a flow. The same scope also handles a flow's entry points, through Add flow entry points and Remove flow entry points. Read operations such as Get a flow, List flows and Export a flow appear under a separate scope, `contact_center_flow:read:admin`.